An alert that fires on every termination in Claude Managed Agents (beta) will also fire when nothing went wrong. Archiving a session ends it and produces the same event as an unrecoverable error: `session.status_terminated`. Threads behave similarly. An archived thread, a thread that hit an unrecoverable error, and an advisor thread whose consultation is over all stop accepting input and are reported by `session.thread_status_terminated`.